**How to send, shape and stop a prompt in Claude Code for VS Code**

1. Open the Command Palette with `Cmd+Shift+P` on a Mac or `Ctrl+Shift+P` on Windows or Linux. Run **Claude Code: Open in New Tab** to bring up the chat panel, where you talk with Claude.
2. Find the prompt box at the bottom of the panel. This is where you write to Claude and control the conversation.
3. Set up the conversation with the controls in the box:
   - Click the model name to change the model and how much it thinks.
   - Click the mode name, which reads something like **Auto**, to choose when Claude asks for permission.
   - Click **+** to attach a file.
   - Click **/** to open the command menu, where you run commands, change settings, or switch accounts.
4. Type your request. For a prompt with several lines, press `Shift+Enter` at each line break, because `Enter` alone sends the prompt.
5. Send it by pressing `Enter` or by clicking the arrow.
6. To interrupt the response, look at the spot where the arrow was. While Claude is working and the prompt box is empty, the arrow is replaced by a **Stop** button, and clicking it stops the response.

Two conditions limit the last step. The arrow turns into **Stop** while the box is empty, so clear any text you have started typing if you want the button. **Stop** also ends the response without necessarily ending everything else: work that Claude started in the background can keep running after you click it.